**Browse Anthropic sources** is where an Owner adds a removed Anthropic catalog source back to a Claude Team or Enterprise organization. Start at **Marketplaces** in **Organization settings**, then follow the path for the layout shown:

* On the **Marketplaces** tab of **Plugins & skills**, select **Add**, then **Add marketplace**, then **Browse Anthropic sources**.
* On a separate **Marketplaces** page, select **Add marketplace**, then **Browse Anthropic sources**.

In either layout, finish by selecting **Add** next to the source.